**I assumed Inference hooks file frames always include the document, roughly what the user sees in the app. Wrong?**

Wrong on both points. In Inference hooks file checks (beta) for Claude Enterprise, the file itself goes to your AI security server only when **Send file content** is on. That switch is off by default and can be turned on only while **Check files** is on. When enabled, it adds the whole file to the file frame, where the upload route can send it, and the whole file can include parts that the app doesn't show.

Turn it on only if your server needs the file's bytes and accepts request bodies up to 64 MiB. A server with a smaller body limit can still use it if you lower **Largest file size (MB)** until the frames fit.